**Hooks that add a secret in Claude Code auto mode**

Hooks in Claude Code can change an action's input, and one such change becomes a risk in auto mode, the permission mode where a classifier model reviews actions instead of you. With server-side classifier review, where the server checks actions as part of the session's model requests, an action may not run from February 16, 2027 if a hook adds a secret to it. Examples include a secret placed in a flag, a header, or a URL.